Before his team installs anything new, an engineering lead at a small retail software company likes to know what comes in the package. One of his developers has asked to add a Claude plugin for QuickBooks work, and he wants to see its parts by name.

The plugin is Intuit Developer, and its page in the Claude marketplace answers him under the heading "What's included". Two components appear there. The first, `build-quickbooks-app`, is for building or integrating QuickBooks through the Intuit Developer Platform. The second, `connect-to-intuit-developer-platform`, connects Claude Code or Codex to the Intuit Developer Platform and diagnoses platform-session access. He can tell the team that the listing divides the work in two: one component deals with the QuickBooks app or integration, and the other deals with the connection to the platform.